**Decision guide: reading a silent tool call on a self-hosted sandbox**

When a tool call seems to go nowhere, the session's state tells you where to look. This guide covers Claude Managed Agents, a beta feature (header `managed-agents-2026-04-01`), with a self-hosted sandbox, where a worker process that you run claims sessions from an environment's queue.

**Is the session `idle` with the stop reason `requires_action`?** That pair is how a custom tool call that never returns appears. Two explanations fit it:

- The call is waiting for your tool confirmation. Give the confirmation.
- Neither a worker nor a client serves the tool. Arrange for one of them to serve it.

One look-alike deserves a check. If the session reached `idle` with `requires_action` and no error event shortly after a worker claimed it, the worker may have failed to mount a memory store. The worker log records that failure.

**Does the call go to a wrapped MCP server, one that the worker reaches through an MCP client?** Then the server may have hung. If that client has no timeout, the hung call turns into an error tool result only when a backstop fires, and the backstop depends on the SDK:

| Worker SDK | What ends the wait | Delay |
| --- | --- | --- |
| Python | The worker's tool call limit | 325 seconds |
| Go | The worker's tool call limit | 325 seconds |
| TypeScript | The MCP SDK's default request timeout | About a minute |

Set a timeout on the MCP client so that the session doesn't have to wait for the backstop.